A CTO at a small SaaS firm has not decided whether to leave the current identity provider, Auth0, and wants to understand what a move to Descope would involve before assigning anyone to it. The Descope plugin for Claude has a skill built for this question, `auth0-to-descope`. It is intended for anyone asking about migrating from Auth0 to Descope, and it names two audiences: a developer carrying out the migration and a technical lead evaluating whether to do it. The CTO fits the second group, so she does not need to be writing code to use it. If she later hands the project to an engineer, that engineer falls in the first group and can use the same skill.